BlackRock Advisor Center, a connector for Claude aimed at financial advisors, can analyze a portfolio along five dimensions: asset allocation, exposures, expenses, risk factors, and concentration. Its listing adds that the connector helps an advisor understand what drives risk across holdings, asset classes, sectors, and factors. One suggested prompt reads "What's driving the risk in this portfolio, and which holdings contribute most?"